# How to track down sessions, text, servers and artifacts in Claude Desktop

The steps below use features that Claude Desktop v1.13576.0 added on 2026-06-16, most of them in Code.

1. **Locate a Code session.** Open the "All sessions" tab, which that release renamed from "Projects". It lists non-project sessions next to project sessions. Narrow the list with the Environment filter, which accepts more than one selection.

2. **Search the conversation.** Use find-in-page. Before v1.13576.0 it covered only the text scrolled into view, and the release extended it to the whole session transcript.

3. **Check a running dev server.** Open the Background tasks panel in Code. Running dev servers were added there with two actions, one to stop the server and one to open its preview.

4. **Look at the files Claude is working on.** In the Code file viewer, images, video and audio play inline, where they previously showed as text. Markdown, CSV and image files refresh on their own when Claude edits them.

5. **Work with the session's artifacts.** In the in-session artifact panel, the title dropdown switches between the artifacts the session has published. The panel shows when an artifact was last updated and lets you copy a share link. Its overflow menu offers open, share and delete.

6. **Find an artifact when you forget where it was made.** Go to the unified Artifacts view, one searchable list of chat, Code and Cowork artifacts. "Filter by" narrows the list by source, and the view also has a "New artifact" menu.